**Four mistaken beliefs about where a Claude response with thinking ends**

These beliefs concern Claude API Messages requests in which Claude reasons in `thinking` blocks before writing its answer.

**"`max_tokens` counts only the visible answer."** It counts thinking and text as one total, and Claude writes nothing beyond it. In a tool loop the limit belongs to each request, not to the loop. One case looks like a violation and isn't: a request that uses server tools can call the model several times, so its `usage.output_tokens` may exceed `max_tokens`.

**"The API rejected my `max_tokens` of 30,000."** If the call wasn't streamed, the SDK is the likely refuser, because the API has no rule of this kind. Above 21,333, the Python SDK raises `ValueError`, TypeScript raises `AnthropicError`, Ruby raises `ArgumentError`, and Go (on `MaxTokens`) and Rust produce an error. The C#, Java and PHP SDKs and the CLI send the request for the models listed in Claude models and let it run until its timeout.

**"A stop sequence ends the response wherever it appears."** The API looks for `stop_sequences` matches outside thinking only. If `END` is a stop sequence and Claude writes `END` while reasoning, the response carries on.

**"An unfinished thinking block can be saved and sent back."** With Resumable Messages turned on, a `thinking` block that hasn't finished does not appear in `content` and carries no signature, so there is nothing valid to return to the API. The token is the only way to continue that block.